The `pyvar-alm` skill, included in the Pyvar Alm plugin on the Claude marketplace, covers several kinds of asset-liability management analysis. Its listing names duration gap, simulation of NII (net interest income) and EVE (economic value of equity), and the six BCBS IRRBB shocks, meaning the Basel Committee on Banking Supervision's shocks for interest rate risk in the banking book. The listing also names repricing gap, non-maturity deposit (NMD) and prepayment models, and FTP (funds transfer pricing). These are among pyvar's 33 functions that the skill runs on the live pyvar.com API.